# How to set up Python and send a first Claude Skills request

These steps follow the Claude Cookbook notebook "Claude Skills for financial applications" (October 15, 2025), which calls Claude's Excel, PowerPoint and PDF skills through the beta Messages API. The notebook assumes that Notebook 1, Introduction to Skills, has already been completed.

**1. Prepare the environment.** Activate a virtual environment, then install the dependencies. Anthropic SDK 2.0.0 or later is required, along with a configured Anthropic API key.

```
pip install -r requirements.txt
```

**2. Load the key and create the client.** The key lives in a `.env` file in the parent directory. If it is absent, the code stops with a `ValueError` before any client exists.

```python
import os
from pathlib import Path
from anthropic import Anthropic
from dotenv import load_dotenv

load_dotenv(Path.cwd().parent / ".env")
API_KEY = os.getenv("ANTHROPIC_API_KEY")
MODEL = "claude-sonnet-5-5"

if not API_KEY:
    raise ValueError("ANTHROPIC_API_KEY not found. Please configure your .env file.")

client = Anthropic(api_key=API_KEY)
```

**3. Send the request.** The notebook runs its Skills requests on `claude-sonnet-5-5` and sets `max_tokens` to 4096. The example below asks for an Excel workbook.

```python
skills = [{"type": "anthropic", "skill_id": "xlsx", "version": "latest"}]
prompt = "Create a financial dashboard Excel workbook with 2 sheets."

response = client.beta.messages.create(
    model=MODEL,
    max_tokens=4096,
    container={"skills": skills},
    tools=[{"type": "code_execution_20250825", "name": "code_execution"}],
    messages=[{"role": "user", "content": prompt}],
    betas=[
        "code-execution-2025-08-25",
        "files-api-2025-04-14",
        "skills-2025-10-02",
    ],
)
```

The method sits under `client.beta`, and the call combines six arguments: the model, the token limit, the skills container, the code execution tool, the user message and the beta names.